The Claude Tag gateway sample deliberately accepts two limitations in how it handles signing keys. First, the key-set URL named by the issuer's discovery document is fetched wherever it points, on any HTTPS host, and is not pinned to the issuer's own host. Second, an issuer emptying its published key set does not take effect at once. Previously fetched keys go on verifying tokens until they reach the key age limit, and then that issuer's tokens get 503 until it publishes a usable key.